**What number goes in the allowance field?**

At an electric-vehicle charging company, a Claude API coding agent fixes bugs in the station dashboard. The team wants it to ration its tokens, and someone proposes a round figure that feels about right.

Task budgets, a beta feature not offered on every current model, show the model a token allowance that it paces itself against. The starting value should come from measurement:

1. Run the agent with no budget and record the tokens each task spends.
2. Use the 99th percentile of that spend as the first budget.
3. Test higher and lower values on the eval, one change at a time.

In Anthropic's coding measurements, tightening the budget lowered pass rate by a few points while cost per task dropped by a much larger share. The pass-rate loss grew as budgets tightened. Those results are directional, so the team's own eval decides where to stop.